The nightly build of a wedding-planning assistant replays saved conversations to test whether Claude keeps its reasoning, and it ends with "inconclusive" instead of pass or fail. The replay uses `drop_block_probe.py`, the probe for preserved thinking on Claude API models such as Claude Fable 5.1, and the responses contain `thinking_mismatch_allowed` entries in `input_transformations`.

Those entries never appear on a request that sets the behavior field under the beta header `thinking-binding-controls-2026-08-01`:

```json
"thinking": {"type": "adaptive", "block_binding": {"prefix_mismatch_behavior": "drop_block"}}
```

The probe always sets that field. It therefore reads such an entry as a sign that the field was stripped en route, treats the turn as not evaluated and marks the run inconclusive, exiting with code 1. The team should inspect whatever sits between the build machine and the API for something that removes the field.